Anthropic's measured runs of the elapsed-time technique (a sentence saying time matters, plus a clock such as `[elapsed 252s]`) used Claude Opus 5.5 on the Claude API and had two implementation details worth knowing. Counting began at the first token of the first response, not when the task started. And in the team configuration, where a lead agent can start helpers, a helper's report came to the lead in a separate message positioned after the clock, not inside the last tool result.